One setting on a declined Claude API request determines whether the basic retry loop applies. That loop sends the same request to one model after another, such as `claude-haiku-5-5` and then `claude-sonnet-5-5`, until one does not return `stop_reason: "refusal"`. If the refused request has Resumable Messages turned on, skip this procedure. The guidance that governs that case is titled Refusals and fallback with Resumable Messages.